**Listing an organization's users sounds like org data to me. So `read:compliance_org_data` for that in the Claude Compliance API, right?**

Organization users fall under `read:compliance_user_data`. That scope covers the endpoints for chats, messages, files, artifacts, projects, sessions, organization users, user preferences and group members. The `read:compliance_org_data` scope is for organizations, roles, groups, effective settings and Security posture, so groups and group members sit under different scopes.

For the user-data endpoints, use a Compliance Access Key, which starts with `sk-ant-api01-`, created in claude.ai with `read:compliance_user_data` selected. A key lacking an accepted scope receives a 403 `permission_error` whose message lists `read:compliance_user_data` and `read:org_audit`, the read-only audit scope, under `Needed one of:`.